**Q: Every project document has an author, so I can count on `user.email_address` always being there in Claude Compliance API responses, right?**

No, `user` can be null. In both `DocumentRetrieveResponse` (the object with the document's text) and `DocumentMetadataResponse` (the metadata-only object), the field describes the document's creator:

```
user: object or null
  id: string
  email_address: string
```

When it is an object, `id` is the user identifier, a tagged ID, and `email_address` is the user's email address. It is null in two situations: the creator's account has been deleted, or the creator is no longer a member of an organization the key may read. Check for null before reading either nested field.